**Q: I built up a pile of skills and memory files while using earlier Claude models. What should I do with them now that I'm on Claude Fable 5?**

Revisit them. Anthropic warns that saved instructions written for an earlier model, such as skills (procedures you have taught Claude) and memory files, often carry corrections that the earlier model needed. Carried forward, those old corrections can constrain a new model.

Anthropic's suggestion for Claude Cowork users is to have Claude Fable 5 do an audit, using this prompt: "Go through my skills and saved memory. Which still fit, and which were written for an older model?"